`models.get` and `models.list` are the IAM permissions for the Models routes on Claude Models on Google Cloud (Anthropic managed). `models.get` authorizes `GET /v1/models/{model_id}`, the route for one model. `models.list` authorizes `GET /v1/models`, the listing route. Both permissions appear in every predefined role: Admin (`roles/claude.admin`), User (`roles/claude.user`) and Viewer (`roles/claude.viewer`).